**Async tools and the summary-plus-three-messages pattern**

*Our agent replaces its history with the `compaction` block and the last three messages. We're adding async tools. Is that still safe?*

Only with two added checks at every compaction. In the Claude API's threshold compaction (beta, header `compact-2026-01-12`), an async tool call can outlast the summary point. First, see whether a call was still running at the `compaction` block, meaning its latest `tool_result` before the block has `status: "running"`. Second, see whether any of the three kept messages holds a `tool_result` for a call made before them. If either is true, those calls need the original messages, so don't replace the list. Append the response to it and continue the request. Locate the block by its type in `response.content`, not by `stop_reason`.